A secondhand marketplace needs to sort a huge daily stream of listings into categories, and its developer is looking for a low price per token among current Claude models.

Claude Haiku 5.5 is priced from $0.10 per million input tokens and $0.50 per million output tokens. Those are starting prices, so the budget should be checked against the full price list. The model has a 1M-token context window, 128K max output and a June 2026 reliable knowledge cutoff, and its effort parameter defaults to `medium` on the Claude API.

Its thinking is adaptive, which means the model decides how much to think, steered by effort. Claude Fable 5.2, Claude Fable 5, Claude Opus 5.6 and Claude Sonnet 5.6 are labeled "Adaptive (always on)", while Claude Haiku 5.5 is labeled just "Adaptive".